**Fetching one Claude Tag Bundle credential from a shell**

To retrieve a single credential of a Claude Tag Bundle from the command line, put the Bundle ID (`capp_` prefix) and the credential ID (`apc_` prefix) in the URL, and authenticate by placing your API key after `Bearer` in the `Authorization` header:

```bash
curl https://api.anthropic.com/v1/organizations/claude_tag/bundles/$BUNDLE_ID/credentials/$CREDENTIAL_ID \
    -H 'anthropic-version: 2026-10-21' \
    -H 'anthropic-beta: experimental-claude-tag-2026-10-21' \
    -H "Authorization: Bearer $ANTHROPIC_API_KEY"
```

This curl command calls the Claude API's beta Get Bundle Credential endpoint.